**My retriever returns a handful of hits per query. Does the Claude API have anything made for passing those in so the answer cites them?**

It does: the search results feature. It lets a retrieval-augmented generation (RAG) pipeline, one that fetches relevant passages before asking the model, pass its retrieved results to Claude as first-class content blocks. Citation support is built into those blocks. Search results are a separate option from the three document types that the citations feature accepts, which are plain text, PDF and custom content. When your input is the output of a retrieval step, search results are the feature aimed at that case.